**Q: Someone told me every idea at Spotify now reaches production within an hour. True?**

That overstates it. Niklas Gustavsson, Spotify's Chief Architect and VP of Engineering, said in his Office Hours interview with Anthropic's Boris Cherny that the time for a developer to take an idea and ship it into production used to be weeks or months a few years earlier. After continued optimization, he said, it had come down to "an hour or something like that." He qualified the figure directly: "Not every idea ships in an hour." According to Gustavsson, many ideas take lots of exploration before Spotify is able to ship them.